A greeting-card generator written years ago sends Claude one long prompt string and reads one string back. It runs through `AnthropicBedrock`, and its owner hopes that this client kept the old call after the upgrade to 1.x of the `anthropic` Python SDK.

It did not. The old interface is Text Completions, and 1.x removes it, from `AnthropicBedrock` as well. Gone are `client.completions.create()` (the `/v1/complete` endpoint's method), the `Completion` types, and the constants `anthropic.HUMAN_PROMPT` and `anthropic.AI_PROMPT`.

Every such call has to be ported to `client.messages.create()`, which takes a `messages` list in place of a prompt string. This is the one change in the 0.x to 1.x upgrade that is not mechanical. The pinned model needs a look too: completions-era code usually names a retired model (`claude-2.x`, `claude-instant-*`), which returns a 404 on any SDK version.